**Changing a Slack channel's stored Claude Tag settings**

A Slack channel that has been set up for Claude Tag can store its own settings. To modify those stored values through the Claude API, send a POST request to `/v1/organizations/claude_tag/slack_channels/{id}`, placing the channel's identifier in the path. This beta operation is named Update Slack Channel. It works on channels only, since a group direct message accepts no settings and produces an HTTP 400 response.